The customer-feedback example from Anthropic shows what a prompt that names JSON keys returned. The prompt asked Claude for `"sentiment"`, `"key_issues"` and `"action_items"` about a complaint over a UI update and pricing. Shortened to one entry per array, the response was:

```json
{
  "sentiment": "negative",
  "key_issues": [
    "Poor UI/UX in recent update"
  ],
  "action_items": [
    {
      "team": "Product",
      "task": "Conduct usability testing and iterate on UI based on findings"
    }
  ]
}
```

`"key_issues"` held strings, while `"action_items"` held objects with `"team"` and `"task"` fields.